An analyst checking results from a franchise agreement review notices that some cells have a null answer. He also wonders whether the supporting text may be trimmed mid-sentence to fit.

Each cell from the tabular-review skill (corporate-legal plugin, Anthropic's claude-for-legal repository) is `{value, state, quote, location}`. The `value` is the typed answer, and it is null if `state` is not `answered`. The `state` is one of four:

```
answered | not_present | unclear | needs_review
```

The `quote` is the verbatim supporting text, and `location` is where that quote lives, such as a section number, heading or page. So his null values are expected wherever the state is one of the other three. On trimming, the skill allows no paraphrase and no ellipsis inside a sentence. Any cut has to fall at sentence boundaries and be marked.